New hires at Olumide's fintech company keep asking what the row described as `Custom Opus model` means in Claude Code's model menu. He has been maintaining a wiki page that translates the rows of their Amazon Bedrock deployment into plain language.

Claude Code has companion environment variables for a model pinned on a third-party provider. `ANTHROPIC_DEFAULT_OPUS_MODEL_NAME` sets the pinned Opus model's display name in the `/model` picker. `ANTHROPIC_DEFAULT_OPUS_MODEL_DESCRIPTION` replaces the default description, which begins `Custom Opus model`. `ANTHROPIC_DEFAULT_OPUS_MODEL_SUPPORTED_CAPABILITIES` takes a comma-separated list of capabilities the model supports.

```bash
export ANTHROPIC_DEFAULT_OPUS_MODEL_NAME='Opus via Bedrock'
export ANTHROPIC_DEFAULT_OPUS_MODEL_DESCRIPTION='Team default for large refactors'
```

Olumide can label the other rows too. The `_NAME`, `_DESCRIPTION`, and `_SUPPORTED_CAPABILITIES` suffixes also work for `ANTHROPIC_DEFAULT_SONNET_MODEL`, `ANTHROPIC_DEFAULT_HAIKU_MODEL`, `ANTHROPIC_DEFAULT_FABLE_MODEL`, and `ANTHROPIC_CUSTOM_MODEL_OPTION`.